**Does declaring a tool function async let Claude work ahead?**

No. Whether a tool's function is async is a property of your own code, and it is a separate matter from whether Claude can proceed before the result arrives. With the tool runner (the beta SDK helper that executes tools and returns their results to Claude automatically), Claude waits for every result, including results from async functions. Letting Claude continue during a slow call is the job of a different thing with a similar name, the Messages API's async tools feature. That feature needs a loop you write yourself.